The metrics-review skill in Anthropic's Product Management plugin examines each key metric on five points. Current value is what the metric reads today. Trend is whether it is up, down or flat against the previous period, and over what timeframe. The "vs Target" check compares it with its goal. Rate of change asks whether the trend is accelerating or decelerating. Anomalies are any sudden changes, spikes or drops.